**`run_your_tools` in the advisor nudge example**

`run_your_tools` is the placeholder for client tool dispatch in Anthropic's Python loop for the beta advisor tool. Given a response's content, it yields one `tool_result` block for each `tool_use` block, linked through `tool_use_id`.

```python
def run_your_tools(content):
    return [
        {
            "type": "tool_result",
            "tool_use_id": block.id,
            "content": "Replace with your tool output.",
        }
        for block in content
        if block.type == "tool_use"
    ]

results = run_your_tools(response.content)
if results:
    messages.append({"role": "user", "content": results})
```

All results travel in one user message. The nudge, a reminder for the executor model to consult the advisor, is appended after that message when it applies.